**If the Claude SDK strips limits like `minimum: 100` out of my structured outputs schema, does anything still check them?**

That depends on whether the helper you use validates responses. Most Claude SDK helpers remove unsupported constraints and send Claude a simplified schema. A helper that also validates responses then compares Claude's response with your original schema, including every constraint you wrote. The check runs in your code.

Take a field declared with `minimum: 100`. Claude is sent a plain integer whose description carries `{minimum: 100}`, and a validating helper still tests the returned value against `minimum: 100`.

Response validation is conditional: a helper that doesn't validate responses skips this step. Confirm which kind you're using before you rely on the SDK to catch an out-of-range value.